# Memo to the Platform Team: The Three Machines You Offered

You asked which of the spare machines can run our self-hosted Claude Managed Agents worker, now that sessions will attach memory stores (beta). The worker is the process that downloads stores into the sandbox and syncs changes back.

Four conditions apply to any candidate. The worker must be one that mounts memory stores, the filesystem must be POSIX, `/mnt/memory` must be writable, and any launcher code of ours must forward the work item's secret to the worker.

**The Windows server is out.** The worker opens memory files with `O_NOFOLLOW`, and for that reason Windows hosts are unsupported.

**The Linux server needs one command**, run before the worker starts, so that the worker's user can write to the parent directory:

```bash
sudo mkdir -p /mnt/memory && sudo chown "$USER" /mnt/memory
```

Please stop there. A pre-made directory such as `/mnt/memory/user-preferences` breaks the session that uses that store, because the worker fails the work item when anything sits at a store's path. An empty directory counts. Confirm as well that the filesystem is case-sensitive, which Anthropic recommends.

**The Mac can work, with two caveats.** First, skip the command above, since the root volume is read-only and `mkdir` cannot produce `/mnt`. An administrator creates `/System/Volumes/Data/mnt/memory` on the data volume, then adds a line to `/etc/synthetic.conf` so that macOS links `/mnt` to `/System/Volumes/Data/mnt`. Second, macOS volumes ignore case by default, so two memory paths that differ only in capitalization collide there.

My recommendation is the Linux server.